**Q: Planning a minimal Claude Managed Agents agent with no toolset enabled, just a memory store. Will that work?**

No. A memory store (beta) gets mounted as a directory inside the session's sandbox once attached, and the agent reads and writes it with the ordinary file tools it uses anywhere else in the filesystem. The agent toolset is required for those interactions, so enable it when you create the agent.

Two setups differ. On self-hosted sandboxes, the directory is not a live mount: your environment worker downloads a copy of the store before the agent's tools run and keeps it synced. On Amazon Bedrock, no directory is mounted, and the agent works with the store through memory tools that the service runs.